**Design note: authentication and endpoints for a service on the Anthropic TypeScript Vertex SDK**

*Context.* Our service calls Claude on Google Vertex through Anthropic's TypeScript Vertex package and its `AnthropicVertex` client. The package has supported Google Vertex since 0.1.0 (2024-01-23). Messages became generally available in 0.2.0 (2024-02-13) as a breaking change, and 0.3.0 (2024-03-19) reported that the Vertex API was no longer in private beta. Every version considered here is newer than those milestones.

*Authentication.* The service needs control over how it authenticates to Google. Two releases matter. Overriding Google auth became possible in 0.3.0, and 0.12.0 (2025-07-03) added `AuthClient` interface support for improved auth flexibility. We plan to use `AuthClient`, which makes 0.12.0 the lowest version that authentication allows.

*Endpoints.* Three endpoint options were added over time: the global endpoint in 0.13.0 (2025-08-05), the US multi-region endpoint in 0.15.0 (2026-04-03), and the Vertex EU region a week later in 0.16.0 (2026-04-10). We haven't settled on one, and 0.16.0 is the first version that includes all three.

*Dependency.* Version 0.19.0 (2026-06-30) raised the package's `google-auth-library` dependency to `^10.2.0`. Our own authentication code also uses that library, so we want to test against the new range from the start instead of meeting it in a later upgrade.

*Decision.* The minimum version is 0.19.0. It postdates the `AuthClient` release and all three endpoint releases, and it is the release that introduced the `^10.2.0` range.